# Migration Log: What Our Traces Showed Before and After Switching Clients

**Stage 1: calling Claude through the OpenAI SDK.** OpenTelemetry tracing on Claude Platform has two kinds. SDK tracing reaches only clients that use the Anthropic SDK, so it could not help us at this stage. API tracing covers any client, the OpenAI SDK included, which made it the option that fit.

A colleague holding the required Admin permission enabled API tracing by adding a destination in the Claude Console. The Admin API is the other way to add one. We run on the Claude API, one of three platforms that support API tracing; the others are Claude Platform on AWS and Claude Models on Google Cloud (Anthropic managed).

**Stage 2: moving the service to the Anthropic SDK, API tracing only.** The new code uploaded files and used the tool runner to execute client tools. Neither appeared in our traces, which is expected:

- Other requests from the SDK, with file uploads as one example, are outside what API tracing captures alone.
- Client tools run by the tool runner belong to SDK tracing, as do tools in a self-hosted sandbox.

Server tools and MCP connector tools are a different case. The API runs those, so API tracing is the kind that records them.

**Stage 3: adding SDK tracing.** Once SDK tracing was on, uploads and client tool uses showed up as spans, the individual steps of a trace. SDK tracing records uploads whether it runs alone or combined with API tracing.

**Decision.** We kept API tracing enabled. Dropping it would hide server and MCP connector tools, and seeing all four kinds of tool takes both kinds of tracing.